**Q: What is a "tool" made of in MCP? I assumed the MCP Server only publishes the schema and I still write the function in my own backend.**

A tool has two parts, a schema and a function, and with Model Context Protocol (MCP) both of them live in the MCP Server. Consider `get_repos`, a tool that gives Claude access to GitHub. If you built the integration without MCP, your own server would hold the `get_repos` schema and its function. Once you use a GitHub MCP Server, that server holds the schema and the function together, and the tool calls GitHub from there. You don't write the function in your backend.